**Q: I want to move my old design system into the new Claude Design. I figure I can just undo it if I dislike the result, yes?**

No, this can't be undone. To bring an existing design system over, you move it from the Artifacts page in Claude. After the move you choose "Finish setting up," and Claude reorganizes the files so that you can preview and edit them. Anthropic's warning follows that step: "This can't be undone."

The new, integrated Claude Design has a revamped Design Systems feature, which you manage in Settings > Design Systems. Each design system becomes an artifact that Claude can use in any conversation, including in Claude Code.